**I edited one tool between turns and lost my entire prompt cache. Why?**

*Claude API, long conversation. All I did was drop one entry from `tools`.*

The `tools` parameter sits at the very front of the prompt prefix, the leading part of the request that gets cached. An edit there changes the start of the prefix, and the entire cache is invalidated as a result. For that reason `tools` is normally treated as fixed for the lifetime of a conversation.

If the tool set has to change partway through, look at mid-conversation tool changes, a beta feature on supported models. It adds and removes tools between turns through blocks appended to `messages[]`, and the cached prefix survives.